# How to prepare Windows policy before rolling out Claude Desktop on 3P

Claude Desktop on third-party (3P) combines the standard Claude Desktop app with a managed configuration that activates third-party inference mode. The rollout runs from checking devices, through choosing a configuration delivery method and installing the app, to verifying the deployment. You can set up one machine first as a trial. The Windows checks below belong to the device-checking stage, and several concern the virtual machine that the app runs on the device for tasks.

1. **Allow the package to install.** Windows policy has to permit trusted app packages from outside the Microsoft Store. If your security baseline configures `ApplicationManagement/AllowAllTrustedApps`, shown as **Allow all trusted apps to install**, enable it. Developer Mode isn't required. Come back to this policy if provisioning the `.msix` package fails with `0x80073CFF`.
2. **Review "Log on as a service".** Find out whether your organization assigns this user right through Group Policy or MDM. Such a policy can stop Claude's virtual machine from starting.
3. **List your hooks.** Look for hooks in plugins and in Claude Code managed settings. Any hook command written for Bash needs Git for Windows on the device.
4. **Test virtual desktops separately.** On virtual desktop infrastructure, Windows is itself running in a virtual machine. Claude's virtual machine starts only if the hosting platform exposes nested virtualization to the one that runs Windows. Run the readiness check, a standalone program that confirms whether a device can run Claude's virtual machine, on one desktop in every pool. If desktops reset when users sign out, keep each user's Windows profile as well.